**`MAX_WAIT_SECONDS`, `MAX_IDLE_SECONDS` and interruption by the user**

These constants limit the two waits of the sample Python async tool loop for the Claude Messages API:

```python
MAX_WAIT_SECONDS = 600
MAX_IDLE_SECONDS = 1800
```

The first applies while the loop holds a wait call, leaving Claude's call to the `wait` tool unanswered. The second applies after Claude ends its turn with a tool call still running. The sample takes only one user message. If you extend it to accept more, a new message from the user should stop the waiting in both places.